**Questions and Answers on the Open Targets Plugin**

*What is Open Targets, and where is it listed?*
It is a plugin in the Claude marketplace. The address of its listing is claude.com/marketplace/plugins/open-targets.

*What field does it serve?*
Its field is the search for drug targets, the things in the body that medicines are meant to act on. The marketplace entry summarises Open Targets as a platform for drug target discovery and prioritisation, which covers both finding candidate targets and putting them in order of priority.

*How does the listing describe the Open Targets Platform?*
In the listing's words, the Open Targets Platform is "a comprehensive tool that supports systematic identification and prioritisation of potential therapeutic drug targets."

*What data does the platform draw on?*
According to the listing, it works from publicly available datasets, which it integrates.

*What does it produce from that data?*
The listing says the datasets are brought together "to build and score target-disease associations." A target-disease association is a link between a possible target and a disease. The platform is described as doing two things with these links: constructing them and assigning scores to them.

*Which kind of task fits this description?*
A researcher who wants to identify potential therapeutic targets in a systematic way, or to prioritise among them, has the kind of task that the Claude marketplace listing says the Open Targets Platform supports.